Under 30 seconds is the allowed difference between Keycloak's clock and the clocks on the servers of a self-hosted Claude Managed Agents deployment whose workload authorization grants Keycloak accepts. An administrator testing the realm has reason to check this gap when a tool call fails although it should succeed, such as the call made after a test change is undone. The `answer` values that can point to the clocks are `invalid_client` and `invalid_grant`.